**From tagged bullets to a Python dictionary**

A Claude summary made of blocks like `<parties involved>...</parties involved>` can be converted to structured data with Python's `re` module. The first expression below captures each tag name with its content, using the backreference `\1` to match the closing tag and `re.DOTALL` to span lines. The second runs once per tag and yields a cleaned list of bullet items:

```python
re.findall(r"<(.*?)>(.*?)</\1>", text, re.DOTALL)

[item.strip("- ").strip() for item in content.strip().split("\n") if item.strip()]
```

Storing each list under its tag name gives a dictionary with keys like "parties involved". The Claude Cookbook summarization guide packages these steps as `parse_sections_regex`.